# Translating a Network Team's Rule List into Claude Tag Domain Entries

A network team hands over four rules to be recreated in a Claude Tag Bundle that is used in an environment Anthropic hosts. The tool is the Claude Tag API, which is in beta for Claude Enterprise organizations. A domain entry is an allow or block rule on the Bundle.

**Rule 1: "Deny all traffic to legacy.example.com."**

```json
{
  "match": {"hosts": ["legacy.example.com"], "methods": null, "ports": null},
  "action": {"type": "block"}
}
```

The `null` under `methods` matters. Spelling out the seven accepted methods would leave others, `PROPFIND` for instance, unblocked, as a block entry stops only the methods it names. The `null` under `ports` restates the block default of every port.

**Rule 2: "Permit example.org and everything beneath it."**

```json
{
  "match": {"hosts": ["example.org", "*.example.org"]},
  "action": {"type": "allow"}
}
```

Two hosts are needed. The wildcard covers subdomains at any depth but skips `example.org`, and the exact name covers nothing else. With `ports` omitted, this allow entry gets `443`, and with `methods` omitted it gets `GET`, `HEAD` and `OPTIONS`.

**Rule 3: "Permit HTTPS to build.example.com on 8443, or on any port."** This rule has no working translation. "Any port" fails because an allow entry's `ports` must be a list and cannot be `null`. The number 8443 lies inside the accepted range of 1 to 65,535, but in an Anthropic-hosted environment an allow entry does not give Claude HTTPS access on any port except 443.

**Rule 4: "Permit SSH to the internal jump server."** This one fails twice. In such an environment, an allow entry opens neither non-HTTP protocols like SSH nor private network addresses.

Rules 1 and 2 are submitted. Rules 3 and 4 go back to the network team with these explanations.